# Worked example: reordering SKU-0057 under StockPilot's reorder policy

The reorder-policy skill in Anthropic's `anthropics/cwc-workshops` repository holds the restocking rules for StockPilot, a workshop inventory agent for an outdoor-gear retailer. It includes an example for one SKU (product item), SKU-0057, with `on_hand = 38`, `reorder_point = 120` and `avg_daily_sales = 18.2`. The chosen supplier has `lead_time_days = 7` and `min_order_qty = 50`.

**Step 1: is an order needed?** The skill reorders only when `on_hand < reorder_point`. Since 38 is below 120, the work continues. Had stock been at or above the reorder point, the answer would be "no reorder needed" and Claude would stop there.

**Step 2: how many units?** The target is 30 days of cover plus safety stock, less what is already held:

```
safety_stock = 1.5 × avg_daily_sales × lead_time_days
order_qty    = (avg_daily_sales × 30) + safety_stock − on_hand
```

Safety stock is 1.5 × 18.2 × 7 = 191.1. The order quantity is 546 + 191.1 − 38 = 699.1, which is rounded up to a multiple of the supplier's minimum of 50, giving 700.

**Step 3: expedite?** Dividing 38 by 18.2 gives 2.1 days of cover against a 7-day lead time. When `on_hand / avg_daily_sales < lead_time_days`, stock runs out before delivery, so Claude is told to pick the supplier with the shortest lead time, even if it is not the cheapest, and to note "expedited" in the purchase order.

**Step 4: record the result.** When acting, Claude appends a line to `/mnt/user/sinks/purchase_orders.jsonl`:

```json
{"sku": "SKU-0057", "supplier_id": "SUP-03", "qty": 700, "expedite": true, "reason": "below reorder point; 2.1d cover"}
```

If only a recommendation is wanted and no side effect was requested, it returns a structured `ReorderDecision` instead, with `sku`, `reorder`, `qty`, `supplier_id`, `expedite`, `confidence` and `notes`.